**Why a smarter prompt did not lower the bill**

Telling a retail agent to look up a customer's orders after login, instead of asking for an order ID, freed one turn, but Claude Sonnet 5 at `low` effort spent it on another lookup, so cost stayed level. On tau2-bench retail, the expense of a task followed the number of turns and the cached prefix that every turn re-reads, which rewording did not shrink. Durable savings came from lowering effort and changing model. These findings are from the first search Anthropic ran, in September 2026, with `hillclimb`, a Claude API skill command.